`display_name` is a body parameter of the Claude API's beta Update External Key endpoint. It holds a human-friendly display name for the external key, which is an organization's CMEK config. The value is an optional string with a minimum length of 1 and a maximum length of 255, or null. It is always editable, including after workspaces reference the config.

```json
{"display_name": "prod-us-key"}
```